A developer who wants to continue, from a phone or browser, a Claude Code session running on their own machine uses Remote Control; that session belongs to whoever ran `claude` and ends once the machine stops running it. An organization that wants sessions on shared infrastructure, operated by its platform team and usable by any user, needs a separate feature: Claude Code self-hosted environments.